**Q: My app has `iq_team:read`, and now product wants to show who manages each Zoom IQ team and who's on it. Will the scope I already have stretch that far?**

It won't, going by the Zoom plugin's classic OAuth scope reference (`classic-scopes.md` in anthropics/knowledge-work-plugins). `iq_team:read`, described as "Get team info in User level", covers only List Account Teams and its deprecated version. Managers and members come under the admin scope, `iq_team:read:admin`, described as "Get team info". That scope lists List Account Teams too, and adds four APIs: Get Team Detail, List Team Managers, List Team Members and List Unassigned Team Users. Your feature points to List Team Managers and List Team Members.